**Environment (Claude Managed Agents)**

An Environment in Claude Managed Agents is the container template that an agent runs in. In the Python SDK it is created with `client.beta.environments.create`, and its `id` is then given to `client.beta.sessions.create` as `environment_id`.

```python
env = client.beta.environments.create(name="ticket-triage-env")
ENV_ID = env.id

session = client.beta.sessions.create(
    agent={"type": "agent", "id": AGENT_ID, "version": 1},
    environment_id=ENV_ID,
)
```

`client` is an `Anthropic()` client and `AGENT_ID` is the `id` of an existing agent. The agent and the Environment are created separately and come together in the session.